A biotech company's developer exports both chats and cloud conversations to an archive. He spots near-identical content twice and plans to delete one copy.

Both copies are worth keeping. In the Compliance API for Claude Enterprise, a chat in the unified Claude experience, including the part that ran in the cloud, is retrieved with the chat endpoints (Get chat messages). The remote session list, `GET /v1/compliance/apps/sessions/remote`, also returns the sessions that such a chat continues in, with `product_surface` set to `cowork_remote`. An export of both therefore contains most of that work twice.

Each record can hold content that the other lacks. For example, user messages in the remote session do not include attached files or long pasted text, and they usually do not indicate that those exist. The chat lists them in `files`.